An associate who keeps a sector team's shared folder tidy wonders how many new files the valuation step will add. With Task 3 (Valuation Analysis) of the initiating-coverage skill, from Anthropic's financial-services repository, the answer is one new file and one updated file. The written analysis arrives as a single markdown document, and four tabs are added to the workbook already built in Task 2:

```
[Company]_Valuation_Analysis_[Date].md
[Company]_Financial_Model_[Date].xlsx
```

The four tabs are a discounted cash flow (DCF) tab with calculations, a sensitivity analysis tab, a comparable companies tab and a valuation summary tab. Task 4 later reads its valuation chart data from these tabs in the same Excel file. The skill forbids completion summaries and extra documents, so nothing else should appear in the folder.